A senior reviewer dreads the idea of machine-written changes landing in his queue. He pictures afternoons lost to pull requests that fail to compile or ignore the style rules, and asks what would stop that.

Spotify's approach, described in Anthropic's case study, puts checks ahead of the pull request. Its background coding agent, built on the Claude Agent SDK, runs a verification process before it sends anything: formatting, linting (automated checks for style and code problems), builds and tests. The purpose is to make sure the changes are valid, shippable code.

According to the case study, this step reduces manual review and repetitive engineering work. The same case study reports that the agent was generating more than 650 pull requests per month that were merged into production.